Claude Sonnet 5.6 and Claude Opus 5.6 are the current releases of the Sonnet and Opus lines on Claude Platform, and Opus 5.6 is also the default model. Sonnet 5.6 bills $2 input and $10 output per million tokens (MTok), with cache reads at $0.10. Opus 5.6 bills $4 input and $20 output per MTok, with cache reads at $0.20. Neither price changed from the predecessor, Claude Sonnet 5.5 or Claude Opus 5.5. Both models have a 1M context window, 128K max output and a default effort of `medium`.